While debugging, Lucía turned on full request logging for her order-lookup server and began returning raw error text to callers. She also reused the server's own login at the identity service for the user sign-in flow, since it was already set up.

Her server is an OAuth-protected MCP server, and all three shortcuts should be undone.

The server's own login is its introspection credentials, which it uses to ask the authorization server whether a token is active. Client and server credentials stay separate, so these should not be used in end-user flows.

For logging, Lucía removes `Authorization` headers, tokens, authorization codes, and secrets from her logs. For errors, she returns generic messages to clients and keeps the details in her own logs.